# How to question Claude about its privacy policy on claude.ai

This procedure, from the Claude Academy course AI Fluency for Scientists (beta), shows how work you share with Claude is stored and used, and how to confirm the answers yourself.

**1. Identify the right document.** The prompt below links to Claude's privacy policy. Team and Enterprise plans are covered by Anthropic's Commercial Terms and Data Processing Addendum, or by your institution's own agreement. On those plans, ask your administrator which one applies and give Claude that document instead.

**2. Open claude.ai, start a new chat and send the prompt.**

```
Read this privacy policy: https://www.anthropic.com/legal/privacy

Answer the questions below from this document only.
1. How is my data used, and stored?
2. Is my data used to train models, and what choices do I have?

For each question, give me a short answer, and cite the specific language from the privacy policy.
```

Should Claude be unable to open the link, turn on web search or attach the document to the chat.

**3. Validate the answers.** The prompt's last line asks for quoted policy language, which gives you something to look up. Find each quote in the policy and read the whole section around it.

**4. Ask for a diagram.** Stay in the same chat and send:

```
Make me a diagram of what happens to something I upload, according to this document.
```

**5. Adjust settings if you wish.** When Claude's answers make you want to change a setting, follow its instructions to do so.